`recording:read` is the Zoom classic OAuth scope described as "View your recordings". In `classic-scopes.md`, a reference in the OAuth skill of the Zoom plugin in Anthropic's knowledge-work-plugins repository, it has seven associated APIs: Get a meeting transcript, Get meeting recordings, List all recordings, Get meeting recording settings, Get registration questions, List recording registrants, and Get a meeting's archived files.